Claude Whiteboards, in beta and offered on paid plans, is one of the named kinds of artifacts in Claude. It works best as a shared board where a person maps out ideas with their team and with Claude. Planning a launch and running a retro are two examples of the work it fits. The kind can be specified in the request, or Claude can select it from a description of the work.